The end-of-turn report is what a child thread in Claude Managed Agents (beta) sends the primary thread's agent when a turn ends. A child stopped by `user.interrupt` does not send it. While the primary thread's agent waits on that child, it starts no further turn until something else reaches it, for example a `user.message` or the report of another thread.